**Some lines in my Claude for Government tenant analytics CSV have requests but a blank spend amount. How do I tell what the spend figure includes?**

Read the `spend_covers` column. Every file from the tenant admin portal's **Analytics** page (beta) except **This table** has it, and it says which requests `estimated_spend_usd_before_discounts` covers:

- `all_requests`: all of the line's requests.
- `self_managed_only`: requests on self-managed tiers, not those counted in `anthropic_managed_tier_requests`.
- `none_all_anthropic_managed`: none, because all of the line's requests ran on Anthropic-managed tiers. The amount is empty.
- `no_usage`: the line has no requests.

Your lines with requests and a blank amount fit `none_all_anthropic_managed`.